**Are all cloud sessions treated alike for retention?**

*Quick one: Claude Tag transcripts and other cloud session transcripts in the Compliance API. Same rules?*

They share one trait: neither group has a default retention period. Who controls them differs.

| Transcript type | Controlled by |
| --- | --- |
| Claude Tag sessions | Your organization. They are deleted along with their channel or Slack workspace. |
| Other remote (cloud) sessions | Your users by default. For sessions that Claude starts from a chat, your organization's retention policy also applies. |

With no default period to schedule against, plan around deletion instead. The Compliance API cannot return either kind of transcript once it is deleted, so export the ones that you must retain to your own archive during ingestion.